`Accumulate` is a method on `anthropic.Message` in the Anthropic Go SDK that assembles a complete Claude message from streaming events. The program declares an empty message before the loop and feeds it every event. Each call returns an error, which should be checked. Here `stream` is the result of `client.Messages.NewStreaming`:

```go
message := anthropic.Message{}
for stream.Next() {
	event := stream.Current()
	err := message.Accumulate(event)
	if err != nil {
		panic(err)
	}
}
```